Some customers of a Claude-based product ask that their own staff or the vendor's staff, not Anthropic's, go over whatever safety monitoring turns up. Others want a say in which party keeps their safety data, or want access to models that come with a 30-day data retention requirement. A company serving Claude to such customers should use Enterprise Frontier Safeguards (EFS) for its customers, a beta capability on Claude Platform.